Capping token use in Claude Desktop involves two integers, a maximum number of tokens per window and the window itself, set with `inferenceMaxTokensPerWindow` and `inferenceTokenWindowHours`. A credential helper script is configured with a string for the script, `inferenceCredentialHelper`, and an integer for its TTL, `inferenceCredentialHelperTtlSec`. Each of these MDM keys, deployed by plist or registry, was part of the baseline set listed under v1.3036.0 on 2026-04-16.